**I figured Claude Code would just stop sending telemetry if the script that supplies our OTLP headers can't run. Is that how it works?**

Telemetry keeps going out. If you manage Claude Code in the terminal from the Enterprise Admin Console and the **OTLP headers helper script** on your **Telemetry & updates** page doesn't run, Claude Code sends telemetry without the headers that the script would have supplied.

The script has to pass Claude Code's checks before it runs: on macOS and Linux the developer's account can't be able to change it or its related files and folders, and on Windows it belongs under `C:\Program Files`. The developer can run `/status` in Claude Code to see why it didn't run.